# Decision guide: which model and which credential in a Foundation Models app

An app built on Apple's Foundation Models framework can add Claude through Claude for Foundation Models, a beta Swift package for the OS 27 betas. Two decisions follow.

## On-device model or Claude?

Stay with Apple's on-device model for lightweight tasks, which is what it is sized for. It is fast, private and available offline. Move a task to Claude when it needs larger context, frontier reasoning, or server-side tools such as web search and code execution. Both run behind `LanguageModelSession`, so the change amounts to a different `model:` argument.

## Which `auth:` mode?

`ClaudeLanguageModel`, the package's entry point, receives its credential through `auth:`.

| Situation | Mode |
|---|---|
| Shipping with no back end | `.appAttest` |
| Sending requests through your own back end | `.proxied` |
| Iterating during development | `.apiKey` |

With `.appAttest`, Apple's App Attest service lets every installed copy show that it is an authentic, unaltered build of your registered app. Anthropic answers with a short-lived access token that charges usage to your workspace. No key is included in the app, and no proxy has to be run.

```swift
let model = ClaudeLanguageModel(
  name: .sonnet5,
  auth: .appAttest(clientID: "clid_...")
)
let session = LanguageModelSession(model: model)
```

The `clid_...` value is the client ID of an app integration created in the Claude Console.

Two conditions can rule App Attest out. It is offered only when requests go to the Claude API at `api.anthropic.com`. It also needs a physical device: neither the Simulator nor hardware lacking a Secure Enclave can attest. Develop in the Simulator with `.apiKey`, and select `.appAttest` for runs on a device.